`ant beta:files list --scope-id` is the `ant` CLI command for listing the files of a Claude Managed Agents (beta) session. Filtering by scope ID requires the Managed Agents beta header, even though the Files API itself is out of beta, so the command needs an added flag, `--beta managed-agents-2026-04-01`. With `SESSION_ID` holding the session's ID:

```bash
ant beta:files list --scope-id "$SESSION_ID" --beta managed-agents-2026-04-01
```